**Block requests that mint new credentials**, the checkbox selected by default on a Claude Tag Google Cloud connection, also causes gRPC calls to be refused. This matters for Google client libraries such as Spanner, Bigtable, Firestore, and Pub/Sub. While the checkbox is selected, the admin should tell Claude in the custom instructions to use the REST transport of those client libraries.